Priya is writing a Claude Code mod, an add-on whose hooks can add commands and drawings to a session. Her mod shows a small form for picking a deployment region, and she numbered each field by its position in a list. The form won't draw, and Claude Code reports `<Select> needs a key`.

This message concerns the tree of elements that her `ui.render` hook returns. `<Input> needs a key` and `<Select> needs a key` mean the element has no `key` prop, its `key` is empty, or its `key` isn't a string. Priya's numbers are the third case:

```js
key: 3
```

She replaces the number with a non-empty string:

```js
key: "region"
```

If Claude Code reports `<Button> needs a key` instead, the fix is the same: give that button a non-empty string as its `key`.